**Q: How do I get rid of the spend-alert banner in the Claude for government admin portal? I figured it would go away after a while.**

Waiting won't remove it. The banner, which appears on every page of the organization admin portal when the billing account's balance runs low or runs out, stays in place until Anthropic adds more credits to the account. Your tenant administrators arrange that funding, so ask them. There is one other way to clear it: move everyone in your organization to Anthropic-managed seat tiers and delete your self-managed tiers. That works because an organization with only Anthropic-managed seat tiers gets neither the banner nor the alert email. Both steps are part of it, the move and the deletion.